# Code review: resetting a service account with two nulls

A pull request adds a shell script that is meant to blank a service account's description and drop its role to developer through the Claude API's Update Service Account endpoint. A service account is a named non-human identity in an organization.

```bash
curl https://api.anthropic.com/v1/organizations/service_accounts/$SERVICE_ACCOUNT_ID \
    -H 'Content-Type: application/json' \
    -H 'anthropic-version: 2026-10-21' \
    -H "Authorization: Bearer $ANTHROPIC_API_KEY" \
    -d '{"description": null, "organization_role": null}'
```

**URL and headers: approved, with a note.** They follow the standard pattern for this endpoint, in which `anthropic-version` is optional. Please add a comment that `$ANTHROPIC_API_KEY` must hold an OAuth access token with the `org:admin` scope. An Admin API key in that variable is not accepted.

**`"description": null`: correct.** Null clears the description, and the field is then stored as an empty string. Any later check should compare against `""`. Omitting the parameter would have kept the old text, and a string (maximum length 2000) would have replaced it.

**`"organization_role": null`: bug.** The script assumes that null resets both fields, but null has a different meaning for each parameter. For `description` it clears the value. For `organization_role` it leaves the role unchanged, exactly as omitting the parameter does. An `admin` account would remain `admin` after this call.

The org-level role is replaced only when the body names one of the two accepted values, `"admin"` or `"developer"`. The requested fix for the last line is:

```bash
    -d '{"description": null, "organization_role": "developer"}'
```